Picture two clients attached to one Claude Managed Agents session (beta). Client A, built on Anthropic's TypeScript reference custom tool loop, is asking its user whether a tool call may run. Client B approves the call before the user answers. Client A's prompt then ends, since the decision has been made. What closes it is a processed `user.tool_confirmation` event whose `result` is `"allow"`, from any sender. A script holding an API key, a Claude API access token or a self-hosted worker's cloud credentials could send one as well, so withhold those from scripts.